Copying settings from last season's project, a developer starting a sailing-route briefing app pastes in the model ID `claude-fable-5-1`. A teammate asks whether that is still the Fable model a new project should begin with.

It is not the current one. Claude Fable 5.1 is a legacy model on Claude Platform, and Claude Fable 5.2 holds the place of current Fable model. The pasted ID does still select an available model, but Anthropic's advice is to consider migrating to Claude Fable 5.2.

Price points the same way. A million input tokens cost $8 on Claude Fable 5.2 and $10 on Claude Fable 5.1, while a million output tokens cost $40 and $50 respectively. A month with 5 million input tokens and 1 million output tokens comes to $80 on Fable 5.2 and $100 on Fable 5.1 at base prices.